A game studio wants one number on a dashboard showing whether Claude's summaries of publishing agreements are getting better. The developer collects ratings from staff, and the scores for identical summaries scatter widely. The producer rewards brevity, while the studio's lawyer marks down anything that omits a carve-out.

The scatter reflects a known pitfall. Evaluating summary quality is notoriously challenging. Unlike many other natural language processing tasks, summarization often lacks clear-cut, objective metrics, and the assessment can be highly subjective because different readers value different aspects of a summary.

Explicit success criteria give raters something shared to look at. For legal summarization with Claude, criteria worth considering are factual correctness, legal precision, conciseness, consistency, readability, and bias and fairness. The developer replaces the single rating with one question per criterion, which shows that the producer and the lawyer were judging different qualities.